**Briefing: the Era Online session at Code w/ Claude 2026**

"Era Online: Resurrecting a 1999 MMORPG with Claude Code" is a session of Code w/ Claude 2026. Its subject is Era Online, a game from 1999 written in Visual Basic 6. The game is an MMORPG, short for massively multiplayer online role-playing game.

**Who did the work.** The revival was carried out by a single person working with Claude. The session's description puts it as "One person (plus Claude)", and the session title names Claude Code as the tool involved.

**How it was done.** According to the description, Claude was allowed to explore the original game first. It then built its own tools, and only after that ported the game to a modern stack. Porting means moving software to a different language or platform, which here meant moving away from Visual Basic 6. The description says the port went through "with remarkably little friction".

**What the session argues.** The lesson drawn from the project concerns the order of work. In the description's words, the session covers "How front-loading context-building makes Claude dramatically more effective downstream." Front-loading context-building means placing the work of understanding a project at the start, ahead of the later tasks that depend on that understanding. The claim is the session's own, and its description refers to Claude without naming a model version.